**The IRC's Burkina Faso dashboard pilot, stage by stage**

This sequence follows the account that Kristy Crabtree, Global Lead of Technology for Programs at the International Rescue Committee (IRC), gave to Anthropic.

**Country selection.** The IRC needed better visualization of its data across sub-Saharan Africa and reached out to six countries. Burkina Faso raised its hand first.

**Problem definition.** The majority of the IRC's time went into defining the problem, although Crabtree said the organization really understood it already.

**Building.** The dashboard was an HTML file made in Claude chat that works without connectivity. Crabtree called it the easiest part of the process; defining the problem took a lot more time.

**Use.** The Burkina Faso team began taking action based on the visualizations and wanted to continue using them. Crabtree thought the team "might protest if we refused." She also said that data lets the IRC decide how to respond to community needs instead of relying on a gut feeling. In her view that flexibility and responsiveness is huge while funding is tight everywhere and the industry is expected to do more with less.

**Governance.** Crabtree said AI adoption will spread organically, which is what one wants, but it raises new governance questions. She put the shift this way: "We have traditionally always been worried about what if something doesn't work out. Now we have to worry about what if something does work." Banny Attiey, the Regional Measurement Advisor for the IRC leading the pilot, said: "Now that adoption seems to be moving so quickly, we're focusing on how to better guide its use and ensure its security, reliability, and integrity." The IRC is addressing this both centrally and within its local programs.